**If I use Move to Claude on a Claude Design project and don't like the result, I can just reverse it and keep editing the original, right?**

No. Anthropic's changelog entry of December 1, 2026 says plainly, "A move can't be undone, and the original becomes read-only." Move to Claude is the option a project's owner chooses in a project on the standalone Claude Design site, claude.ai/design, to bring it into Claude. Once you choose it, you can't reverse the move, and the original can no longer be edited. The other way to keep a project before the site closes on December 14, 2026 is to download it as a ZIP with the project's files.